**Filling an asset register from the stack**

A bakery franchise records each cloud resource in an asset register. After the storage for its Claude-based order-taking assistant is created, a developer starts hunting through separate AWS pages for the bucket, the key and every role.

The CloudFormation stack reports all of it. The template for a customer-held Amazon S3 bucket under Enterprise Frontier Safeguards (EFS) on Claude Platform defines these outputs:

- `BucketName`: the bucket.
- `BucketRegion`: the region shared by the bucket and key.
- `KeyArn`: the KMS key that encrypts the bucket.
- `TemplateVersion`: the file's version, with the value `"2"`.

Seven more outputs give one role ARN each: `IngestRoleArn`, `ReadRoleArn`, `MaintenanceRoleArn`, `MediaErasureRoleArn`, `VerifyRoleArn`, `TranscriptsRoleArn` and `ReviewRoleArn`. The stack itself is created from the file in the **Connect storage** dialog box; the published copy is for review only.